**Q: How does the Zoom plugin's sample chatbot confirm that an incoming webhook really came from Zoom?**

It checks a signature. In the chatbot example of the partner-built Zoom plugin for Claude (anthropics/knowledge-work-plugins), `verifyZoomWebhookSignature(req)` reads the `x-zm-signature` and `x-zm-request-timestamp` headers and throws if either is missing. It joins `v0`, the timestamp and the stringified request body with colons, then computes an HMAC-SHA256 hex digest keyed with the webhook secret token in `ZOOM_VERIFICATION_TOKEN`. The signature must equal `v0=` followed by that hash, or the function throws.

```javascript
const signature = req.headers['x-zm-signature'];
const timestamp = req.headers['x-zm-request-timestamp'];

if (!signature || !timestamp) {
  throw new Error('Missing signature headers');
}

const message = `v0:${timestamp}:${JSON.stringify(req.body)}`;
const hash = crypto
  .createHmac('sha256', process.env.ZOOM_VERIFICATION_TOKEN)
  .update(message)
  .digest('hex');

if (signature !== `v0=${hash}`) {
  throw new Error('Invalid webhook signature');
}
```